Beta headers to delete for Claude Fable 5.2 vary with the Claude Opus model that the Messages API code starts from:

- **Claude Opus 4.7 or earlier:** any context-window beta header.
- **Claude Opus 4.5 or earlier:** `effort-2025-11-24` and `interleaved-thinking-2025-05-14`.
- **Claude Opus 4.1 or earlier:** `token-efficient-tools-2025-02-19` and `output-128k-2025-02-19`.

Each line applies to every model it includes, so Claude Opus 4.1 code follows all three. Code from Claude Opus 4.5 or earlier also drops `fine-grained-tool-streaming-2025-05-14` and turns on fine-grained streaming for each user-defined tool that needs it.